**Is it true that roughly nine in ten organizations in Anthropic's agents survey were using AI for coding?**

Yes. The 2026 State of AI Agents Report stated that nearly 90% of the organizations surveyed used AI to assist with coding. The number comes from the late-2025 survey of over 500 US technical leaders that Anthropic conducted with the research firm Material. Anthropic called the result unsurprising, pointing to the growth of agentic coding over the previous 12 months. The wording of the figure matters: it counts organizations using AI to assist with coding, and it applies to the surveyed group as of late 2025.